Claude Fable 5.2, Claude Opus 5.6, and Claude Haiku 5.5 join Claude Sonnet 5.6 in the current Claude lineup, and every one of them has a 1M-token context window and 128K max output.

| Model | Input / output per million tokens | Thinking | Default effort | Knowledge cutoff |
| :---- | :---- | :---- | :---- | :---- |
| Claude Fable 5.2 | $8 / $40 | Adaptive, always on | `high` | June 2026 |
| Claude Opus 5.6 | $4 / $20 | Adaptive, always on | `medium` | October 2026 |
| Claude Haiku 5.5 | From $0.10 / $0.50 | Adaptive | `medium` | June 2026 |